# Briefing: PDF forms without fillable fields in the anthropics/skills pdf skill

**Situation.** Some PDF forms have no fillable fields. For these, FORMS.md in the pdf skill of Anthropic's anthropics/skills repository has Claude complete the form by adding text annotations, which requires coordinates for each entry.

**Order of preference.** Coordinates extracted from the PDF structure come first, since the skill considers them more accurate. Visual estimation is the fallback.

**Extraction.** Claude runs `python scripts/extract_form_structure.py <input.pdf> form_structure.json`. The resulting file contains:

- `labels`: each text element, with x0, top, x1 and bottom in PDF points
- `lines`: the horizontal lines marking row boundaries
- `checkboxes`: small square rectangles, reported with center coordinates
- `row_boundaries`: the top and bottom of each row, calculated from the horizontal lines

**Choice of approach.** When the file holds meaningful labels that correspond to form fields, Claude is directed to the preferred "Approach A: Structure-Based Coordinates". When the PDF is scanned or image-based and yields few or no labels, it is directed to "Approach B: Visual Estimation".

**First task under Approach A.** Claude reads form_structure.json and identifies four things. Label groups are adjacent text elements that make up a single label, as "Last" and "Name" do. Rows are found by grouping labels whose `top` values are similar. Field columns begin where a label ends, so an entry area starts at x0 = label.x1 + gap. Checkbox coordinates are taken directly from the extracted structure.